The toolroom lead keeps a sheet by hand, and its part numbers look identical to the ERP's yet refuse to match. Some entries end in an invisible space, and others mix capital and small letters. The data-consolidate skill in Anthropic's Claude for Manufacturing plugin sorts these rows into Class 5, case and whitespace, one of its eight mismatch classes for rows that find no partner in a join. The class covers trailing spaces and inconsistent capitalization, usually from a manual export or a hand-maintained sheet. It is detected when rungs 1–2 of the normalization ladder, the numbered steps that test whether a cleaned-up key finds a partner, produce a match. The proposed fix is to trim and case-fold the keys for comparison.